Enterprise Frontier Safeguards (EFS) keeps the Compliance API on in a Claude Console organization. An organization with EFS can't turn off the Compliance API itself, because two features, Safety Cases and Access Transparency, need it. An organization that can't turn the API off should ask its Anthropic account team or Anthropic support at support.claude.com.